**Tracking session state from Bedrock events**

*We're building a dashboard for Claude Managed Agents sessions on Amazon Bedrock and would love to show status changes, including for individual threads. Which event types cover that?*

Look at the `session.*` family returned by the beta List Events endpoint (`GET /anthropic/v1/sessions/{session_id}/events`). It has twelve types.

Session status: `session.status_running`, `session.status_idle`, `session.status_rescheduled` and `session.status_terminated`.

Per-thread status: `session.thread_status_running`, `session.thread_status_idle`, `session.thread_status_rescheduled` and `session.thread_status_terminated`.

The remaining four: `session.error`, `session.updated`, `session.usage` and `session.thread_created`.

To fetch only the ones your dashboard needs, pass those names in the `types[]` query parameter, which matches against each event's `type` field.